Test fixtures for a ferry-timetable app were written by hand, and each event with no log position was given an explicit `null`. All tests passed. Against the live Compliance API Activity Feed, the "unlogged" counter never moved, because the check looked for a key that was present and set to `null`.

The feed represents this state differently. When an Access Transparency event has no leaf (no entry in the organization's transparency log, which is in beta), the `transparency_log_leaf_index` key is left out of the JSON altogether. It is not sent as `null`.

A robust verifier treats the missing key and a `null` value as the same thing. In Python, `dict.get` covers both:

```python
index = event.get("transparency_log_leaf_index")
has_leaf = index is not None
```

The developer should keep one fixture with `null` and add another with the key removed, then assert that both produce `has_leaf == False`.